`claude_code.plugin_installed` and `claude_code.plugin_loaded` are the OpenTelemetry events for auditing Claude Code plugins. The first records installs, such as those made with the `/plugin` command. The second records each enabled plugin when a session starts. In both events, third-party plugin names and marketplace names are redacted or omitted unless `OTEL_LOG_TOOL_DETAILS=1` is set.